**Q: Can I tell my agent how many tokens it has left so it finishes up in time? Using the TypeScript Agent SDK for long tasks.**

Use `taskBudget`, an alpha option shaped `{ total: number }`. It sets an API-side task budget measured in tokens. Once it's set, the model is told its remaining token budget, so that it can pace its tool use and wrap up before the limit.

```typescript
import { query } from "@anthropic-ai/claude-agent-sdk";

const result = query({
  prompt: "Analyze this code",
  options: { taskBudget: { total: 50000 } },
});
```

The default is `undefined`. Don't confuse it with `maxBudgetUsd`, a separate option that stops the query when the client-side cost estimate reaches a USD value.